**Keeping leftover files to a minimum after Claude finishes coding**

Developers who want fewer new files remaining after an agentic coding session can handle it in the prompt. Current Claude models, such as Claude 4.6 and later, may write scripts and helper files to test and iterate. Asking Claude to clean up after itself addresses the leftovers, and Anthropic's sample prompt does it in one sentence: "If you create any temporary new files, scripts, or helper files for iteration, clean up these files by removing them at the end of the task."